**`slack_threads` on the token exchange activity**

`slack_threads` is an optional array on the Compliance API activity `ccr_agent_proxy_anthropic_oidc_token_exchanged`, which records the Claude Code agent proxy exchanging an identity token for cloud credentials. When the session originated from Slack, it lists the threads in the session's provenance, at most 64 entries. Each entry has `channel_id`, `team_id` (the workspace), `enterprise_id` (empty outside an Enterprise Grid) and `thread_ts` (empty when no thread is recorded, such as a session bound to a whole channel or one that began before its thread existed).

```json
{
  "channel_id": "C0123ABCDE",
  "enterprise_id": "E0123ABCDE",
  "team_id": "T0123ABCDE",
  "thread_ts": "1714000000.123456"
}
```